A technical writer, Oren, built a Claude Code plugin that only reads and searches documents and calls one issue-tracker tool, which he has replaced with a canned answer file. He wonders how many permissions his test command must spell out.

For this setup, `claude plugin eval` (Claude Code v2.1.269 or later) needs no `--allow-tools` grant. Claude Code pre-approves two groups:

- Read-only tools that the case lists in its `allowed_tools` field, drawn from `Read`, `Glob`, `Grep`, `Skill`, `Agent`, `TodoWrite`, and the task tools `TaskCreate`, `TaskGet`, `TaskList`, `TaskUpdate`, and `TaskStop`.
- Mocked MCP tools, meaning tools answered from a Markdown file such as `evals/mocks/tracker/create_issue.md`.

Listing `Read`, `Glob`, or `Grep` doesn't pre-approve every path on the machine. `Bash`, `Write`, `Edit`, `WebFetch`, and `WebSearch` would still need a grant.